**Claude Code 2.1.327 on Windows: PowerShell lookup and speed**

Claude Code 2.1.327 improved start-up time on Windows when there is no Git Bash and no `pwsh` on PATH. In that case it checks PowerShell's standard install locations at once. As part of the change, System32's `powershell.exe` now wins over a copy that appears earlier on PATH. The release also made the PowerShell tool faster by up to about half a second per command.